# Self-test: five true-or-false statements on per-message effort

Per-message effort is a Claude API beta feature in which an empty `system` message with `output_config.effort` changes the effort level for later turns. Decide whether each statement holds, then read the answer.

**1. The new level applies to one reply and then reverts.**
False. It starts at a `user` turn with new input and remains in effect until a later message changes it. A turn containing only `tool_result` blocks does not count as new input.

**2. Claude Haiku 5.5 accepts an effort change while `thinking` is `{"type": "disabled"}`.**
False. Claude Haiku 5.5 and Claude Opus 5 return a 400 error stating that effort cannot change when thinking is disabled. Claude Sonnet 5.5 returns it with `thinking: {"type": "between_tools"}`. Leaving out the `thinking` field (`Thinking` in C# and Go) or sending `thinking: {"type": "adaptive"}` allows effort to vary.

**3. On Claude Fable 5.1, editing the top-level effort value mid-conversation steers the model as reliably as a per-message change.**
False. Claude Fable 5.1 tends to stay consistent with its earlier replies, which were written at the previous level, so a top-level change is less reliable.

**4. The Amazon Bedrock InvokeModel API (`bedrock-runtime`) takes the beta value in the request body.**
True. Put `mid-conversation-output-config-2026-07-01` in the body's `anthropic_beta` array instead of sending it as a header.

**5. An effort-only `system` message is exempt from placement rules even when it sits next to a `system` message with content.**
False. In that case, both messages must follow the placement rules for mid-conversation system messages.